**Fixes when the main agent answers a neighbour's questions**

Anthropic's single-agent-loop-kit offers two fixes for a problem that can follow a fold, the change in which a subagent becomes a skill and tools in the main agent. The problem is that the main agent uses a tool it just gained to answer questions that belong to a neighbouring subagent. One fix is to say in the tool description what the tool does not cover. The other is to fold or merge the neighbour next. The fix is done as its own variant, a separately scored version of the system.